DirectBooker is a hotel booking plugin listed in the Claude marketplace at claude.com/marketplace/plugins/directbooker. A user can add it to Claude to find hotels and then book them direct, meaning with the hotel itself. Its listing summarizes the plugin's scope in three parts: search, availability and reservations. The tagline on the listing reads "Find great hotels, then book direct."